To get its route-sheet agents talking to the company's model proxy, a snowplow contractor's developer wrote a small relay that intercepts outgoing calls and rewrites them. The self-hosted Claude Managed Agents server makes that relay unnecessary, because it can send model calls directly to a proxy that you run, called a model gateway.

Set `inference.provider` to `gateway` (the default is `anthropic`). The gateway settings apply only under that provider, so a gateway URL alone changes nothing. Four settings are then required, and none has a default: the URL, the request format, the map of model IDs, and the credential supplier.

```yaml
inference:
  provider: gateway
  gateway:
    url: "https://models.example.com/messages"
    format: anthropic-messages
    model_map:
      "<model-id-agents-name>": "<model-id-gateway-expects>"
  credentials:
    supplier: env
    env:
      var: GATEWAY_KEY
```

This YAML goes in `compose.config.yaml` on Docker Compose, or in the Helm chart's `server.config` value on Kubernetes. Restart the servers after the edit.